Claude can act on messages from an MCP App widget with no user click across all open chats, tasks, and Code sessions if the user chose **Always allow** for that widget. From Claude Desktop on 3P 20.12914.0, chats and tasks offer this option when a widget sends Claude a message, and a choice made earlier in a Code session, before the update, extends to chats and tasks. Administrators who don't want users to have the option can set either of two keys to `false`: `mcpPersistentAlwaysAllowEnabled` or `mcpWriteToolsAlwaysAllowEnabled`.